A cinema chain runs three regional organizations under Claude Enterprise. Its reporting developer plans to start with a credential for one region and widen it to the others once the prototype works.

That order does not fit the Compliance API, because a Compliance Access Key's access is set when the key is created. The organizations it covers have to be decided beforehand, and a new key covers one organization unless it is created at admin.claude.com. For a tool meant to span all three regions, the developer raises the coverage question before anyone creates a key.

Who creates the credential depends on its type. Primary owners and organization owners create Compliance Access Keys in claude.ai. Console Admin API keys come from organization admins, on the Admin keys page of the Claude Console at `platform.claude.com/keys/admin-keys`.